**Is there anything in Anthropic's legal plugins for checking a privilege log before we produce?**

Yes. The litigation-legal plugin in Anthropic's claude-for-legal GitHub repository includes a skill named privilege-log-review, which gives a privilege log its first pass. The easy privilege calls get made, and the hard ones get flagged for an attorney; the skill does not decide close calls. You run it as `/privilege-log-review` and pass either a log file or a document set as the argument. Its description says it is meant for requests like "review the privilege log", "priv log" or "check privilege on these docs", and for the situation where you have a log to QA before production.